**Q: New to MCP here. In plain words, what does SEP-1319 change?**

It changes how the Model Context Protocol (MCP) specification is organized. SEP-1319, created on 2025-08-08 and now Final, is a structural refactoring: the payload of a request, meaning the data it carries, gets its own independent definition, and the RPC (remote procedure call) method definition points to that definition. The payload of `CallToolRequest` is one example. With this split, the description of the data no longer depends on the description of the remote procedure that transports it. The stated aim is a specification that is clearer, more modular and easier to maintain. As a Final proposal it records the accepted design; the current specification holds the authoritative requirements.